A translation agency's sync tool has one helper that takes any item attached to a claude.ai message and reads `item["id"]` to fetch it. That rule suits uploads and tool-made files, but not the versioned documents Claude writes.

In the Compliance API, each array on a chat message has its own content endpoint, and the value to pass depends on the array. Entries from `files` and `generated_files` are downloaded by `id`. Entries from `artifacts` are downloaded by `version_id`, which changes with each revision while the artifact's `id` stays fixed. In plain Python:

```python
for key in ("files", "generated_files", "artifacts"):
    for item in msg.get(key) or []:
        ref = item["version_id"] if key == "artifacts" else item["id"]
        queue.append((key, ref))
```

Keeping `key` in the queue lets the downloader pick the content endpoint for that array. These endpoints are for Claude Enterprise organizations and need a Compliance Access Key with `read:compliance_user_data`.